**I'm creating the KMS key for our Enterprise Frontier Safeguards bucket by hand. What kind of key does it need, and why does the policy mention S3?**

For customer-owned Amazon S3 storage in Enterprise Frontier Safeguards (beta), create a symmetric, single-region KMS key with rotation turned on. It must be in the same AWS account and region as the bucket.

Take the key policy from the CloudFormation template that you download in the Claude Console's **Connect storage** dialog. The policy does two jobs. It makes your account the key's administrator, and it allows Amazon S3 to call `kms:GenerateDataKey` for this account and this bucket. That second permission is there so that S3 Inventory can deliver its daily reports.